An engineer moving old scripts over to Python pastes long blocks of code into her instructions for an AI model. She worries that it is unclear where her directions stop and the pasted material begins.

Templates from the prompt generator in the Anthropic Console, announced May 20, 2024, often handle this by placing variables between XML tags. Variables are input fields where custom data can be inserted. The tags follow a best practice of clearly delineating the different parts of a prompt. Anthropic's example for translating code to Python looks like this:

```
Your task is to translate a piece of code from another programming language into Python.

Here is the code to translate:

<code>
{{CODE}}
</code>

The code is written in {{LANGUAGE}}.
```

The longer and more ambiguous `{{CODE}}` variable is wrapped in `<code>` tags, while the simple `{{LANGUAGE}}` variable is positioned inline within its sentence.